**Q: We reach Claude through a cloud provider. Does the Rust SDK support that, and what do I need to enable?**

The Anthropic Rust crate (`anthropic`, public beta) has clients for five platforms, each behind its own Cargo feature:

| Feature | Platform | Module |
| --- | --- | --- |
| `vertex` | Vertex AI | `platforms::vertex` |
| `google-cloud` | Claude Models on Google Cloud | `platforms::google_cloud` |
| `aws` | Claude Platform on AWS | `platforms::aws` |
| `bedrock` | Amazon Bedrock | clients in `platforms` |
| `foundry` | Claude in Microsoft Foundry | `platforms::foundry` |

For example, `cargo add anthropic --features bedrock` adds the Amazon Bedrock clients. The two Google features also have the variants `vertex-no-google-auth` and `google-cloud-no-google-auth`, which leave out the google-cloud-auth crate. With either variant, your program is responsible for supplying the access tokens.